**Q: I already ran `gcloud auth login`. Doesn't that cover Claude Code too?**

It doesn't. `gcloud auth login`, like `gcloud init`, signs in the gcloud CLI itself. When Claude Code calls Claude on Google Cloud (Google managed), it relies on a different set of Google Cloud credentials, known as Application Default Credentials, and those have their own sign-in:

```bash
gcloud auth application-default login
```

This step is per person, so every teammate runs it for their own account, even on a project that an admin has already prepared.